On fixed asset depreciation, the `journal-entry-prep` skill in Anthropic's finance plugin sets out four key considerations. Depreciation should be run from the fixed asset register or schedule. New additions should be verified as set up with the correct useful life and method. The preparer should check for disposals or impairments that require a write-off. Book and tax depreciation tracking should be kept consistent with each other.